**My understanding is that the Atlan plugin lets Claude Code trace where a table's data comes from and where it goes, and can also change metadata. Have I got that right?**

Yes, both are among its core capabilities. The Atlan plugin for Claude Code supports lineage traversal in two directions, upstream and downstream, so you can ask something like "Show me the upstream lineage for the orders_fact table". It can also update asset metadata. A third core capability is semantic search across your Atlan data catalog, which handles requests such as "Search for all tables related to customer revenue".